**The parameterless `CacheControlEphemeral` and its optional `Ttl`**

`CacheControlEphemeral` can be constructed with no arguments in the Claude API C# SDK. Its `Type` is set to `"ephemeral"` without any action from the caller, and `Ttl`, the lifetime of the prompt cache entry, may be omitted. A caller who wants to choose the lifetime assigns `Ttl.Ttl1h` for one hour or `Ttl.Ttl5m` for five minutes in an object initializer.

```csharp
// nothing to pass
CacheControl = new CacheControlEphemeral(),

// lifetime chosen explicitly
CacheControl = new() { Ttl = Ttl.Ttl1h },
```